**Preventing Claude from starting subagents in Claude Code**

Claude Code offers a narrow and a broad way to stop Claude from launching subagents through the Agent tool. The narrow way targets a single built-in subagent with a deny rule for that subagent. The broad way applies to built-in and custom subagents alike, so Claude cannot use the Agent tool to start either kind. For that, put the tool name `Agent` in the `permissions.deny` array.